**Reviewing a clear after the fact: would the prompt or the log have flagged a hidden comment?**

Most likely neither did. The Security posture page in claude.ai asks for confirmation before clearing an attestation, but when your organization cannot see the comment, that confirmation does not mention it. The clear deletes the comment anyway, and the deletion cannot be undone.

One case is worded differently: an Accepted risk or Failed attestation on an automatic control, noted as not in effect because the control's check passes. That confirmation warns that anything saved as a comment will be deleted.

As for the log, the Activity Feed records that the clear happened, but the activity does not indicate that a comment was deleted.